**Where most of a whole-task wait goes**

Suppose a report generator on Claude Platform is judged on how long the full job takes. Most of that time usually goes to writing, because Claude models produce their responses one token at a time. A sentence of preamble adds to the wait, and so does a stretch of thinking, whether or not anyone reads it. Removing either shortens the job. The quantity being reduced is output tokens, thinking included, and lowering it is a recognized latency lever. A shorter prompt, by comparison, mostly saves cost when the whole task is what gets timed.